## Architecture memo: concurrent sessions that share a memory store

**Problem.** Our support agent runs on Claude Managed Agents with a `self_hosted` environment. Every session attaches one common memory store, and we want several sessions active at once on a single Linux host.

**Constraint.** `EnvironmentWorker`, the SDK worker (Python, TypeScript or Go), owns each store directory from start to finish. When it claims a work item whose session has stores attached, it creates the directory, downloads the store using that item's per-session `secret`, and removes the directory at session end. It refuses the item when something already exists at the path. Two sessions on one host would need the same path under `/mnt/memory/` for the same store, so they can't mount it simultaneously.

**Decision.** Each session gets its own sandbox, which avoids the path conflict with no further coordination.

- Polling remains on the host, through `ant beta:worker poll --on-work` or the SDK poller.
- The per-session image is built around the SDK worker. Its entrypoint constructs `EnvironmentWorker` and calls `handle_item()`. We don't use `ant beta:worker run` in the image, because the `ant` CLI worker doesn't mount stores.

**Filesystem requirements.** Memory stores need POSIX (Linux or macOS only), preferably on a case-sensitive filesystem. The image needs a writable `/mnt/memory`. Where a worker runs directly on a host, that parent directory is prepared before startup and owned by the worker's user:

```bash
sudo mkdir -p /mnt/memory && sudo chown "$USER" /mnt/memory
```

Neither the image build nor host provisioning may create per-store subdirectories.

**Platform check.** Memory stores on self-hosted environments are unavailable on Claude Platform on AWS and Claude Models on Google Cloud (Anthropic managed), so this design doesn't transfer to either.